**Monthly invoicing job: resize a logo, merge some PDFs, write a formatted spreadsheet. What does Claude have for that in the code execution container?**

Each of those steps has a library waiting. The Claude API's code execution tool pre-installs seven file-processing packages in its Python 3.11 container: openpyxl, xlsxwriter, pillow, pypdf, pdfplumber, python-docx and python-pptx. For your job, pillow handles the logo, pypdf and pdfplumber cover PDFs, and openpyxl or xlsxwriter produces the workbook.

Four utilities are installed as well: tqdm, python-dateutil, pytz and sqlite3. The date and time zone packages are useful for billing periods. Plan around the pre-installed set, since the container has no internet access and nothing else can be installed at runtime.